**Q: So I copied over the `.claude/` folder from Anthropic's cwc-long-running-agents repo, and besides the shell scripts there's a Markdown file in there. What does it tell the agent to do?**

That file is `.claude/CLAUDE.md`, and in the anthropics/cwc-long-running-agents config it sets out three conventions for the agent. The first is a progress-file convention. The second is to work on one feature at a time. The third is proof before passing. That last convention has a counterpart among the Claude Code hooks in the same folder: `track-read.sh` and `verify-gate.sh` deny marking a test as passing until evidence, such as a screenshot or console log, has been Read.